Claude Code Review skips reviews when any of three things runs out: the monthly spend limit set for the Claude Code Review service, the organization's overall monthly spend limit for usage credits, or the organization's balance of usage credits. Skipping also begins once what's left is less than the expected cost of one review. In each of these cases, developers see a comment on the pull request.